"Where does the address go, and where do I say which tools are on?" asks a junior engineer connecting a museum audio-guide app to a remote collections server. He has been trying to fit everything into one object.

The MCP connector, the beta Messages API feature for remote Model Context Protocol (MCP) servers, splits this into two components. The MCP server definition sits in the `mcp_servers` array and holds connection details: the URL and authentication. The MCP toolset sits in the `tools` array and configures which tools to enable and how to configure them. The server's name links the two.

```python
response = client.beta.messages.create(
    model="claude-opus-5-6",
    max_tokens=1000,
    messages=[{"role": "user", "content": "Who painted item 42?"}],
    mcp_servers=[
        {
            "type": "url",
            "url": "https://collections.example.com/sse",
            "name": "collections",
            "authorization_token": "YOUR_TOKEN",
        }
    ],
    tools=[{"type": "mcp_toolset", "mcp_server_name": "collections"}],
    betas=["mcp-client-2025-11-20"],
)
```

This Python SDK example enables every tool with default configuration.